**Q: I want two Claude Code sessions going on one repo, one for auth and one for a separate fix. Is it fine to just open two terminals in the same folder?**

That isn't safe, because two sessions working on the same files lead to conflicts. Use worktrees instead. A worktree gives each session its own independent file tree, so multiple agents on the same codebase can't clobber each other's changes. Start a session in a new worktree by giving the worktree a name:

```
claude --worktree feature-auth
```

Launch the second session the same way with a different worktree name.